**Reply to a forum post: "Can my market-news agent run on Bedrock?"**

Hi Tomasz,

You described a Claude Managed Agents agent that looks up recent articles on an industry, opens each one and writes a digest to a file. You want it on Amazon Bedrock. Here is how each piece stands.

The product itself is there. Bedrock offers Managed Agents in beta, for all models, so model choice isn't your obstacle.

Your obstacle is a pair of built-in tools. The agent toolset (the tools that Claude can call autonomously in a session) has eight members, and two of them aren't available on Bedrock: `web_search` and `web_fetch`. Your digest leans on both, the first for finding articles and the second for pulling content from a URL.

For finding articles, there is a named alternative. Give the agent AWS's Web Search Tool through Amazon Bedrock AgentCore Gateway, and it can search the web without the built-in `web_search`.

For opening a specific URL, don't assume the same tool covers you, since it is offered as the answer for web search. One option is a custom tool: you define the operation, Claude emits a structured request, your code runs it, and you return the result to the session. Choose a name such as `article_get`, because a new custom tool name can't match a built-in tool's name, and a request that breaks this rule returns a 400 error.

You also asked which beta header the toolset requires. It is `managed-agents-2026-04-01`. A beta header is how experimental features and new model capabilities are unlocked before they join the standard API.

Good luck with the digest.